**Metadata attached to image files sent to Claude**

Metadata attached to an image file never reaches Claude. No Claude model, Claude Opus 5.6 included, parses or receives metadata from the images passed to it. A prompt asking Claude to report a value held only in a file's metadata therefore points at information Claude does not have. A developer who wants Claude to use such a value can supply it in a `text` content block beside the `image` block.